**Unexpected blocks in a ski resort assistant**

A ski resort's assistant checks lift status, snow depth and rental stock through three tools. It runs on Claude Sonnet 5.5 with up-front reasoning turned off, at `high` effort or below as that setting requires:

```json
{"thinking": {"type": "between_tools"}}
```

The developer's parser assumes that no thinking content can appear, yet responses from the Claude API still contain `thinking` blocks. Nothing is misconfigured. With `between_tools`, Claude Sonnet 5.5 does not think before responding, but the short updates it writes between tool calls come back as thinking blocks.

Her parser therefore has to handle that block type. It should also keep the blocks when it continues the tool loop: with tool use, every `thinking` and `redacted_thinking` block from the assistant turn is passed back exactly as received, or the request can get a 400 `invalid_request_error`.